Shrinking the history was supposed to make a Go translation-project assistant lighter. Instead, right after the Claude API summarized a long session, the logs show a 404 and then the entire old conversation going out again with the summary attached.

The assistant combines message threads (beta) with compaction at a token threshold, the `compact_20260112` edit. Threads accept one form of it on the Claude API, Claude Platform on AWS, and Claude in Microsoft Foundry. The SDK thread helper leaves this case to the application. After `stop_reason: "compaction"`, its next turn gets a 404, and it either replays everything including the `compaction` block or stops using `thread`. Because messages precede the block, the API might not store the replay, and then the helper replays every turn or stops using `thread`.

To send only the summary, start a new thread from `thread.Params` whose `messages` hold just the block in an `assistant` message, after checking that its `content` isn't `null`.